**Keep, label, resend or discard: what to do with a Claude Messages API message**

A `stop_reason` exists only where the request succeeded. It sits in the body of a response that contains a message, and it explains why generation ended normally. A failed request looks different: its HTTP status is in the 4xx or 5xx range and its body holds error details. The table sorts some successful responses by the treatment that their content needs.

| `stop_reason` | Treatment of the content |
| --- | --- |
| `end_turn` | Keep and use it. With async tools, a tool call can still be running. |
| `max_tokens` | Label it as incomplete, or continue generating. |
| `model_context_window_exceeded` | Label it as incomplete, or continue generating. |
| `pause_turn` | Resend it unchanged as an assistant message. |
| `schema_enforcement_failed` | Discard it. |

**Labeling.** A truncated answer can look finished to the person reading it, so add a notice after the text. "[Response truncated due to max_tokens limit]" suits the first case and "[Response truncated due to context window limit]" suits the second. Continuing from where the output left off is the alternative. Claude 4.5 and later models can return `model_context_window_exceeded`; earlier models need the `model-context-window-exceeded-2025-08-26` beta header.

**Discarding.** `schema_enforcement_failed` marks the rare response, made with structured outputs or strict tool use, that doesn't match your schema. Models later than Claude 5.5 can report it. Drop the response, and leave its tool calls unexecuted.

**Where the two categories meet.** Resumable Messages (beta) changes the handling of `max_tokens`, `model_context_window_exceeded` and `pause_turn`. With the feature enabled, a `pause_turn` response is continued with its resumption token. Sending the continuation with the feature on and no token can turn a normal pause into a failed request with a 400 status.